**`permission_policy` set several ways in one Managed Agents agent**

`permission_policy` can differ across one Claude Managed Agents agent definition. Below, built-in tools default to `auto` (the server evaluates each call), `bash` uses `always_ask` (calls wait for approval), and both web tools are disabled. The `github` MCP toolset also uses `auto`, which lets calls to a third-party service run with no one reviewing them.

```json
{
  "name": "Ops Agent",
  "model": "claude-opus-5-6",
  "mcp_servers": [{ "type": "url", "name": "github", "url": "https://mcp.example.com/github" }],
  "tools": [
    {
      "type": "agent_toolset_20260401",
      "default_config": { "permission_policy": { "type": "auto" } },
      "configs": [
        { "name": "bash", "permission_policy": { "type": "always_ask" } },
        { "name": "web_fetch", "enabled": false },
        { "name": "web_search", "enabled": false }
      ]
    },
    {
      "type": "mcp_toolset",
      "mcp_server_name": "github",
      "default_config": { "permission_policy": { "type": "auto" } }
    }
  ]
}
```